**Q: I opened the IAM page for our whole Key Vault to add Anthropic's service principal. Right place?**

Go one level down. For Claude's customer-managed encryption key (CMEK), the role assignment belongs on the individual key, not on the vault. In the Azure portal:

1. Open the vault, select **Keys**, and open the key itself.
2. On the key's **Access control (IAM)** tab, click **Add > Add role assignment**.
3. On the **Role** tab, pick **Key Vault Crypto Service Encryption User** and click **Next**.
4. On the **Members** tab, click **Select members**, search for `anthropic-cmek-client-us`, select it, click **Select**, and then click **Next**.
5. On the **Review + assign** tab, click **Review + assign**.

Anthropic's service principal must already exist in your Entra tenant before you begin these steps.